**Telling GitHub's webhook apart from the MCP webhook**

A pull request event can travel over two POSTs before it nears the agent, and only one of them is governed by the MCP Events extension. When GitHub notifies the MCP server, that is the upstream channel: GitHub's own webhook product, set up server-side. When the MCP server then delivers the event to the forward proxy, the extension applies. In the example from SEP-3415 (created 2026-10-05), this second, independent hop is the `events/subscribe` webhook.